**I'm new to this. When I delete a Managed Agents session through Amazon Bedrock, how does the API know which session I mean?**

You name it in the URL. Delete Session (Amazon Bedrock), a beta endpoint of the Claude API, has exactly one path parameter, `session_id`. It is a string, and it is the unique identifier of the session to delete. It fills the last segment of the route `DELETE /anthropic/v1/sessions/{session_id}`.

For a session with the ID `sesn_011CZkZAtmR3yMPDzynEDxu7`, the path becomes:

```
/anthropic/v1/sessions/sesn_011CZkZAtmR3yMPDzynEDxu7
```

Because the session at that ID is deleted permanently, a mistaken value in this segment matters.